**A ready starting point for a firewalled Claude Code container**

A team that wants Claude Code in a Docker container with restricted network access does not have to write the configuration from nothing. A default-deny iptables firewall is already part of a published template, which is meant to be copied into your repository and then tailored. Edit the allowlist to match what your work needs to reach, choose a suitable base image, and set the Claude Code version that is pinned. The template is the example dev container, found in the claude-code repository.